`allowed_hosts`, `allow_package_managers` and `allow_mcp_servers` are optional additions to the networking setup of an `anthropic_beta_environment` resource in the Anthropic Terraform provider (beta). Leave all three out at first and begin from the bare limited form:

```hcl
config = { cloud = { networking = { limited = {} } } }
```

Add one only when the Managed Agents job running in that environment needs it. The resource's page on the Terraform Registry gives the exact argument shapes, which can differ from API request bodies.